**Our team wants one set of Claude Code permission rules for the whole project. Where did that get stored, and why does an ancient config of mine mention `LSTool`?**

Shared project permission rules got their home in Claude Code 0.2.67, released on April 17, 2025, which allowed them to be saved in `.claude/settings.json`.

The `LSTool` name is a leftover from before version 0.2.82 (April 25, 2025). That release renamed tools for consistency: `LSTool` became `LS` and `View` became `Read`, among other renames. An old config that lists `LSTool` or `View` is using the earlier names. Version 0.2.82 also added support for the `--disallowedTools` flag.